**Q: I budgeted a sprint for a custom pager and timestamp filter for Access Transparency events, figuring they'd have their own response format. Too much?**

You can drop that work. Access Transparency events, which record Anthropic personnel viewing your covered content, arrive as `anthropic_access` activities in the Compliance API Activity Feed and follow that feed's ordinary rules. Responses use the usual envelope of `has_more`, `first_id` and `last_id`, and pagination is shared with every other activity type. For date ranges, use the feed's `created_at.gte` and `created_at.lt` filters.

The new work is in parsing. Each `anthropic_access` activity has the standard Activity fields plus access-specific ones, such as `accessed_at`, `accessor_department`, `reason_code` and `resource_details`.